**Where's the list of unanswered tool calls in a Claude Managed Agents session?**

*Terse version: session stopped, some call is blocking, which one?*

Look at `stop_reason.event_ids`. In Claude Managed Agents (beta), when a tool call is still waiting on you and the session has nothing else to do, the session emits `session.status_idle` with `stop_reason.type` set to `requires_action`. The `event_ids` field lists the calls still waiting. In Python:

```python
with client.beta.sessions.events.stream(session.id) as stream:
    for event in stream:
        if event.type == "session.status_idle" and event.stop_reason.type == "requires_action":
            print(event.stop_reason.event_ids)
```

The condition matters if the session uses async tools. There the agent can keep working while a call waits, so this idle event can arrive much later or not at all.